**An old limit that no longer does anything**

While tidying her team's shared configuration, Hana finds a line that a former colleague added to restrict how many helpers Claude could start over a whole session. On current Claude Code installs, sessions pass that number freely.

```json
{
  "env": {
    "CLAUDE_CODE_MAX_SUBAGENTS_PER_SESSION": "50"
  }
}
```

`CLAUDE_CODE_MAX_SUBAGENTS_PER_SESSION` was removed in Claude Code v2.1.224 and is now a no-op. It previously capped the total number of subagents that Claude could spawn with the Agent tool in one session. The default was 200, and spawning past the cap failed with `Subagent spawn limit reached`.

Hana can delete the line. Two other limits still apply: the concurrent subagent limit, set with `CLAUDE_CODE_MAX_CONCURRENT_SUBAGENTS`, and the depth limit on nested subagents, set with `CLAUDE_CODE_MAX_SUBAGENT_SPAWN_DEPTH`.